The Polygon blockchain is where timestamps for creative work are anchored when a creator registers them through spArxx.io, a connector available in the Claude marketplace. According to spArxx.io, such a timestamp can be verified independently from then on, forever, and the person verifying it need not trust the company; the public chain is the only thing that has to be trusted.